**Worked example: three untrusted workloads on Google Cloud**

A team runs Claude Managed Agents (beta) with self-hosted sandboxes on Claude Models on Google Cloud (Anthropic managed). Its agents execute code submitted by three outside contributors, and the team trusts none of that code. On this platform the team writes its own worker, the process that picks up work by calling the Environments Work endpoints.

*Step 1: identify the credential.* Because the team reaches Managed Agents through a cloud platform, the worker signs in with that platform's credentials. The environment service key, `ANTHROPIC_ENVIRONMENT_KEY`, is not what authenticates it.

*Step 2: test the first layout.* The draft puts all three contributors in one Google Cloud project, with one workspace each. This layout fails. The worker's IAM role covers every workspace in the project, so a worker meant for contributor A can also reach the workspaces of B and C. Dividing a project into workspaces places no limit on that reach.

*Step 3: correct the layout.* The team creates three Google Cloud projects, one per untrusted workload.

*Step 4: protect the credentials from the tools.* The team runs tool calls in a place from which neither the worker's cloud credentials nor the cloud metadata server can be reached. This rule applies on every cloud platform, Google Cloud included.

*Step 5: look inside each sandbox.* Separate projects divide the contributors from one another, but they say nothing about two tool executions in the same sandbox. Anthropic's security boundary ends at the sandbox, which leaves isolation between individual tool executions entirely to the team. It applies least privilege to the process user and mounts only the directories that the tools require.